A hotel group runs several linked Claude Enterprise organizations. An engineer scripting a trial of a concierge plugin for one staff group plans to reuse an admin key created in the head-office organization, but the plugin lives in a regional one.

That plan fails because of how scopes, the permissions attached to an Enterprise Admin API key, work for the Plugins API. Looking up the group with `GET /v1/organizations/rbac_groups` needs `read:rbac_groups`. Changing installation settings needs `write:plugins`, and that scope acts only on the organization in which its key was created.

Two setups work. The engineer can create a single key in the regional organization that holds the plugin and grant it both `read:rbac_groups` and `write:plugins`. Alternatively, a second key created in that organization can handle the steps that write the installation settings.